**The `github_repository` resource and its `url`**

`github_repository` is a resource type for Claude Managed Agents sessions (beta `managed-agents-2026-04-01`). It clones a repository into the container when the session starts. Its `url` takes the plain `https://github.com/{owner}/{repo}` form, with no `.git` suffix, and the SSH form is not the one to use. Cloning happens on Anthropic-hosted `anthropic_cloud` environments; self-hosted sandboxes don't clone GitHub repositories. In Python, with `GH_TOKEN` holding a GitHub token:

```python
{
    "type": "github_repository",
    "url": "https://github.com/anthropics/claude-cookbooks",
    "authorization_token": GH_TOKEN,
    "checkout": {"type": "branch", "name": "main"},
}
```